# A handover conversation about three MCP tunnels

Priya was taking over MCP tunnel operations for two Claude Enterprise organizations. She and Marco went through the tunnel pages in **Organization settings > Tunnels** together.

**Priya:** The first tunnel lists **Connect tokens**. I see no **Beta** badge and no **Beta token**.

**Marco:** Then it's on release 3.0.0 or later. When you need a newer release, use the standard upgrade.

**Priya:** The second one says "Use connect tokens for this tunnel". Does that identify the release?

**Marco:** Only partly. That message, or a **Beta token**, fits two situations. The tunnel may run a `3.0.0-alpha` release of the Helm chart, which has its own alpha-release upgrade. It may also have moved from alpha to 3.0.0 or later, and then the standard upgrade is right. Find out which release it runs before you start.

**Priya:** Could the **Beta** badge settle it?

**Marco:** No. For these tunnels you choose by the banner or the token, never the badge. In either situation, go through the research preview upgrade checks first. They cover access, a Tunnels API key, the IP allowlist and the **Beta token**.

**Priya:** The third tunnel, in the other organization, shows almost nothing. It has no **Connect tokens** section and no banner.

**Marco:** That's the research preview in an organization that lacks access to MCP tunnels. There's no upgrade to choose yet. Ask the Anthropic account team for access, and then reopen the page to see which path it indicates.

Priya noted a standard upgrade for the first tunnel, a release check for the second, and an access request for the third.